Habit almost sends the developer of a board-game rules helper to a JWT-decoding website. The service can't authenticate to the Claude API, and he wants to see what its token says.

That token must stay off such sites. It is a JWT-SVID from Idira Secure Workload Access, a live credential that Workload Identity Federation exchanges for an Anthropic access token.

The claims worth reading are `iss` (issuer), `sub` (the SPIFFE ID), `aud` (audience) and the lifetime, and they are inspected where the workload runs. On Kubernetes, that means `kubectl exec` in the application container. On virtual machines and bare metal, it means running the decoding command as the workload's user. He then compares the output with the registered issuer URL, the SPIFFE ID that the rule matches, `https://api.anthropic.com`, and `3600` seconds or less unless the issuer's maximum was raised.